**I tried adding our company's plugin marketplace from claude.ai. It's hosted on GitHub Enterprise Server, and I got a GitHub access error. Did my admin block it?**

That error points at your account, not at an admin restriction. When you add a GitHub Enterprise Server (GHES) marketplace from claude.ai and see a GitHub access error, your own GitHub Enterprise account hasn't been connected yet, so connecting it is what's needed. An organization restriction looks different: adding a Claude Code marketplace from a GHES URL then produces a policy error, which means marketplace sources are restricted and an admin needs to add a `hostPattern` for the host.